**Why a replayed Claude Fable 5.2 transcript may arrive without its reasoning**

Transcripts saved under one account and replayed under an unrelated second account lose something on Claude Fable 5.2. The earlier reasoning is removed, because the API drops `thinking` blocks that a different account produced. Keep track of which account generated each stored conversation and choose the replay account from that record. Two choices work: the originating account itself, or any account linked to it.